Partner drivers for the beta SDK toolsets in Anthropic's Python and TypeScript SDKs come from four companies:

| Partner | Toolset |
| --- | --- |
| Browser Use | Browser |
| Browserbase (Stagehand driver) | Browser |
| Daytona | Computer |
| E2B | Browser and computer |

A driver operates the browser or desktop for Claude. Unless the browser is a throwaway, prepare a URL policy first, along with a browser profile that isn't signed in to accounts you wouldn't hand to Claude.